Take a pipeline whose working model is fixed in advance as a low-cost or non-Claude one, so swapping in a strong Claude model to do the job is off the table. The strong model can still earn its cost by being called once at the start to produce a plan, then staying out of the run entirely, with no mid-run interaction. An eval-driven cost search treats this constrained executor as a documented exception, one that justifies a preflight for a multi-model topology.